The Enterprise Frontier Safeguards (EFS, beta) setup check on Claude Models on Google Cloud (Anthropic managed) has you confirm that objects arrive in your bucket, but that signal fails when the bucket is shared between workspaces. If another workspace already sends data to the same bucket, new objects don't show that the new workspace's bucket selection took effect. Ask your Anthropic account team before you send real traffic to the new workspace.